**Making hints and dividers easier to see in Claude Code**

When hints, timestamps or disabled items in Claude Code are too faint to read, the color to change is the one for secondary text, and its custom theme token is `inactive`. If the trouble is with faint borders, dividers or symbols, the token is `subtle` instead. Add either name to the `overrides` object of a theme file stored in `~/.claude/themes/`:

```json
{
  "name": "Clearer hints",
  "base": "light",
  "overrides": {
    "inactive": "#555555",
    "subtle": "#888888"
  }
}
```